**Q: I'm writing a parser for the Zoom Probe SDK final report. I suspect the field names aren't stable across versions. Is that so, and what does the report hold?**

Your suspicion is correct. The probe-sdk skill of the Zoom plugin for Claude (partner-built, in the anthropics/knowledge-work-plugins repository) warns that field naming may vary by version. It gives two pairs: `basicInfo` versus `basicInfoEntries`, and `supportedFeatures` versus `featureEntries`. For that reason it recommends version-aware adapters, meaning code that reads the report according to the version in use. As for contents, a typical final report includes three parts: the network diagnostic result, basic info entries and supported feature entries.